`ChangeNotApplicable` is the exception that merchant backend methods raise in two cases under the rules of `/scaffold-commerce-agent`, a commerce-builder plugin command in `anthropics/commerce-agents`. When a system is not yet wired, its config switch stays on and the merchant method raises the exception naming that system. When a system is live but its flow is not indexed, reads call the system while merchant `stage_*` methods raise it. On the shopping side, a method for an unwired system simply raises, and the executor answers that the tool is temporarily unavailable.